The REFINE BRIEF of the math-proof `siege` skill drives the revision passes over a drafted proof, run as steps named `refine_2`, `refine_3` and onward in order. Its goal for the judge sub-agent is to "make proof.md strictly better". The judge re-derives the weakest steps, hunts for errors as a hostile referee would, and uses `python3` to check every concrete computational claim it relies on.